With only two engineers to spare, the engineering manager at a small hotel group wants just one thing for now: an in-app helper that answers guests' service questions. He doubts his team can take on a full set of shopping and back-office features at once.

Anthropic's blueprint for commerce agents on Claude doesn't require that. Its Claude for commerce page tells teams to start with the skills that match their surface and leave the rest. Skills are the capabilities listed for each agent, and customer care is one of five listed for the consumer agent. The setup flow walks through three decisions: where the agents run, which systems they connect to, and which workflows the team wants to change. His team can answer those for guest service alone, pick customer care, and leave skills such as promotions or campaign management unused.